Each user's own Metal permissions are respected when Claude reviews deal context, inspects source documents, maps contacts, finds relevant firm history or runs approved workflows. That is the claim made in the Claude marketplace listing for Metal, the deal intelligence entry on claude.com. Its wording on workflows is specific: the ones it runs are those described as approved.